At a small publishing house, a developer hears that an editor plans to reorganize the folders of stored style notes. She worries that her Terraform configuration will lose track of one document once it moves.

The reference she needs is the document's ID. In the `anthropic_beta_bedrock_memory` data source of the Anthropic Terraform provider (public beta), a memory is a text document at a path inside a memory store. The optional `memory_id` argument, a String of the form `mem_...`, is the ID of the memory to retrieve, and the read-only `id` attribute exposes it too. A memory's ID stays the same when its path changes, and retrieving, updating or deleting a memory is done by passing that ID.

```hcl
data "anthropic_beta_bedrock_memory" "style" {
  memory_store_id = "memstore_..."
  memory_id       = "mem_..."
}
```